A contractor named Tobias is porting a language school's classroom app from Windows to the browser. His Windows habits keep failing him: he looks for helper objects, a drawing pipeline and delegates, and none of them match what he finds.

The Zoom plugin in Anthropic's knowledge-work-plugins repository has a singleton hierarchy guide that maps each habit to its web counterpart. According to the guide, the Zoom Video SDK for Windows reaches features through helpers such as `getVideoHelper()`, renders video through the Canvas API or Raw Data Pipe, and delivers events through delegate callbacks.

The Zoom Video SDK for Web works differently on all three counts. Features come from the Stream and from feature clients, obtained with calls like `getMediaStream()` and `getChatClient()`. Rendering uses `attachVideo()`, which returns a VideoPlayer. Events are subscribed on the client:

```javascript
client.on('event', handler);
```